Analytics & Search Console Skills, a plugin by Automations.app for Google Analytics 4 (GA4) and Google Search Console, has a reporting side. Its Claude plugin marketplace listing says it helps build four kinds of output: custom reports, Explorations, dashboards and ecommerce funnels. This building work is one part of what the plugin's 20 practical skills cover.